Review of what Anthropic's automated misuse checks find is limited in both people and time on Claude Platform. As for people, it is restricted to approved reviewers on one small, specialized Anthropic team. As for time, it happens only for as long as a workspace keeps Anthropic Human Review on. An organization that also wants to know the kinds of reasons Anthropic would have for accessing content can consult the Access Transparency reason codes.